Before any ideas are generated, a researcher is asked three questions. What is their background: field, position, the lab's expertise and resources, and limits on time? Where do they start: from a vague area of interest, a specific problem, existing work, or nothing at all? What do they want: a publication, a degree requirement such as a thesis chapter, funding, a startup foundation or career development? Collecting these answers is Phase 1 (Preparation) of the Skill 9 complete workflow in the scientific-problem-selection skill of Anthropic's Bio-Research plugin.